**Why would a small XML edit break a whole PowerPoint deck, and how do I protect myself?**

According to the PowerPoint XML Reference in the pitch-deck skill of anthropics/financial-services, direct XML editing can corrupt a file if it isn't done carefully, for three reasons. PowerPoint XML has interdependencies, such as relationship files and content types. Invalid XML or a missing relationship can corrupt the entire file. Shape IDs must also be unique across each slide.

The reference's safeguard is stated as a firm rule: "Always work on a backup copy". It says never to edit the original file directly, so make the copy before you touch any XML.